A customer who wants their own Claude organization to pay for Claude usage in a product approves that product's OAuth app a single time. From that approval on, the organization stays tied to the app, and either side, customer or developer, can end the tie. Claude Platform OAuth, currently in beta, calls this tie a connection, and it is part of the Linked billing feature.